How much of our Claude Code token usage touches the cache, and on which model? A platform lead at a legal document drafting startup asked this after seeing only a single combined number in a teammate's report.

The Claude Code Analytics API answers per model. Each record from `/v1/organizations/usage_report/claude_code` has a `model_breakdown` array with one entry for each Claude model used. The entry's `model` field holds the identifier, such as `claude-opus-5`, and its `tokens` object holds four counts: `input` and `output`, plus the cache-related `cache_read` and `cache_creation`.

```json
{
  "model": "claude-opus-5-6",
  "tokens": {
    "input": 100000,
    "output": 35000,
    "cache_read": 10000,
    "cache_creation": 5000
  }
}
```

Grouping the entries by `model` and summing each count gives her a table with one row per model. The endpoint is part of the Admin API and needs Admin API credentials.